**Giving different teams different plugins**

An engineering team might need a plugin to be mandatory while another department shouldn't have it at all. On a Claude Enterprise plan, an admin can mark that marketplace plugin "Required" for the engineering group and "Not available" for the other group. Two further states exist, "Installed by default" and "Available to install." These per-group states are called group-level overrides, and they govern plugin access across chat, Cowork, and Claude Code for any plugin in the organization's marketplace.